Before shipping an invoice-description tool for freelancers, its developer wants to know every specific failure that one Claude API SDK call can produce. So far he has been sending bad requests on purpose and noting what comes back.

The SDK answers this directly. An error code is the specific identifier in `error.details.error_code`, such as `enforced_spend_limit_reached`, and each code has a class or constant named after it. The doc comment on an SDK method lists the class or constant for every code that this method can return. For all codes across the API, `ErrorDetails` in the API reference has the full list.

Locating a class can take one more step. Classes for different codes might live in different namespaces, so copying the prefix from a known class is unreliable. Searching the SDK's source code for the class name shows where it is defined.